The README draft for a knitting-pattern helper contains a tidy sentence. The helper shows crafters which pattern row supports each answer, and its author, Sunniva, has written: "Works on any Claude model, with zero data retention on all of them, no conditions."

Only the first half of that sentence is accurate. The helper uses citations, the Claude Platform feature that returns the exact document passages behind each claim. Citations are available on every model through the Messages API. Availability and data handling are separate questions, however. Citations are eligible for zero data retention, but restrictions apply to Covered Models, so the eligibility is not unconditional.

Sunniva splits the sentence in two: "Citations work on every Claude model through the Messages API. The feature is eligible for zero data retention; restrictions apply to Covered Models." Her requests are unchanged and still enable `citations` on each `document` block.